**Product manager asking: can Claude traces land somewhere that connects them to our users?**

Mixpanel does this. As a partner platform, it receives Claude's OpenTelemetry (OTel) traces tied to your users. A trace is the full record of one request through your system, and the Claude API and the Anthropic SDK can generate traces for Messages API requests, tool uses and Claude Managed Agents sessions. PostHog, an all-in-one platform for building successful products, is a partner destination as well.

Expect metadata at first. The default content mode, Metadata only, includes identifiers, timing, status and token counts but not prompts or responses. Full content adds those, and the receiving platform keeps them under its own access and retention settings.